**Briefing: Guardrails in the litigation-legal /claim-chart Skill**

Anthropic's claude-for-legal repository includes a litigation-legal plugin whose `/claim-chart` skill builds patent claim charts and civil element charts. Several of its guardrails, which apply in both modes, govern what may go into a cell.

**Citations.** A pin cite points to a precise place in a document: a column/line, page, deposition page:line, Bates number or ¶. The skill treats each one as a claim about the cited document, and the attorney verifies it. Claude is told not to fabricate cites; where none can be produced, the cell becomes `needs-evidence` or `gap`. Every verbatim quote must be traceable in the companion CSV and in the spreadsheet's hidden source column. In the skill's words, "A quote without a source is not evidence."

**No silent supplement.** Thin evidence is labeled `needs-evidence` or `gap` and is not extrapolated. The instructions bar Claude from closing a gap with web search, training data or "how these cases usually go." If it is unclear whether an element is met, Claude is to flag the question rather than decide it, and the `partial` state tells the attorney which part is missing.

**Jurisdiction.** Elements vary by jurisdiction. The skill's template library is only a baseline, and the controlling pattern jury instruction or statute governs.

**Formula injection.** Spreadsheet programs can execute text that begins with certain characters as a formula. Each cell written to CSV, XLSX or Sheets is therefore checked for a leading `=`, `+`, `-`, `@`, `\t` or `\r`, and such a cell is prefixed with an apostrophe (`'`). The default is neutralize-then-write.